Claude Mythos 5.2 is the current Mythos model, which means Claude Mythos 5.1 is no longer the newest in that line. Anthropic provides migration guidance that describes what changes when moving from Claude Mythos 5.1 to Claude Mythos 5.2. The older model, which is available only to organizations verified through Anthropic's verification programs, still has the status Active (verification required).